**I'm writing an MCP client and tool definitions are eating my context window. Any fix?**

Try tool search. In the Model Context Protocol (MCP), the server securely exposes capabilities while the client orchestrates them and manages context, so keeping context lean falls to you. Anthropic's April 22, 2026 article recommends progressive-disclosure patterns, and tool search is one: rather than loading every tool definition upfront, it defers them, letting the agent search the catalog at runtime and pull in relevant tools when needed. In Anthropic's testing, tool search tended to cut tool-definition tokens by 85%+ while maintaining high selection accuracy.